"View all projects" is a Claude Security setting that controls whether members may open every project in their workspace. That includes archived projects and projects not shared with them. The Claude Compliance API (`GET /v1/compliance/activities`) records a change to it in the `updates` array of a `ClaudeOrganizationSettingsUpdated` activity, with `current_value` and `previous_value` each an optional boolean or null.

```json
{
  "type": "claude_security_view_all_projects_enabled",
  "current_value": true,
  "previous_value": false
}
```